**How does the Rust MCP client know when Claude is finished and it can print an answer?**

It stops when a reply contains no tool requests. In the Rust client from the Model Context Protocol (MCP) "Build an MCP client" tutorial (docs version 2026-07-28), `process_query` first sends the user's query to Claude along with the tools that the MCP server offers. Then it enters a loop. On each pass it walks through the reply's content blocks, saving the text of `text` blocks in `final_text` and gathering `tool_use` blocks, which are Claude's requests to run a tool, in `tool_uses`. An empty `tool_uses` list ends the query, and the collected text is returned as the answer:

```rust
if tool_uses.is_empty() {
    return Ok(final_text.join("\n"));
}
```

Otherwise the client runs the tools and asks Claude again, for at most `MAX_TOOL_TURNS` rounds.